**Briefing: where things belong in the launch-your-agent repository**

The anthropics/launch-your-agent repository holds a Claude Code skill for building agents on Claude Managed Agents. Its CLAUDE.md file assigns a fixed place to several kinds of material.

*Examples.* Only examples with official grounding may appear in the menu that the skill shows during its interview with the founder. The project's own ideas go to §5 of the examples bank, which serves as the other-ideas backlog.

*Styles for the overview page.* The page that describes the built agent takes its styling from `overview.css`, a sibling file that is always linked and never inlined. The skill copies it once into `my-agent/`, the folder generated for the agent. The HTML beside it is written one time and afterwards edited in place, with updates to any slot whose build-sheet field has changed.

*Test output.* A test begins with `/launch-your-agent`, from the project copy or the installed copy, and `/wrap-up` handles the close-out. Tests run inside `test-runs/run-NN/`. This gitignored scratch space can be deleted safely, and it prevents the generated `./my-agent/` folder from cluttering the repo root.

*Fixes.* Each friction point and each missing instruction found while testing is logged. Corrections to SKILL.md and its references are made in the repo copy first, and that copy is then re-synced to `~/.claude/skills/`.

*Logs and follow-ups.* Logs of test runs and any outstanding follow-ups are kept in `CLAUDE.local.md`, which is untracked. CLAUDE.md is not the place for them.